The support channel at a bike-share company has accumulated months of experimental Claude settings. The operations developer wants a clean slate without losing the channel's sessions and memory.

A channel reset through the Claude Tag API fits. The API is in beta and available to Claude Enterprise organizations only. A reset keeps sessions and memory, and it works like this:

1. Clear each setting except a reply mode, which can't be cleared.
2. If the request returns `runner_pool_restricted`, resend it without the environment setting.
3. To also remove the channel's own Claude Tag Bundle attachments, detach each Bundle.

After a reset, the channel inherits whether Claude is on. Get Slack Channel returns stored values unless `include_inherited` is used, so an inherited setting shows as `null` in the JSON. That `null` doesn't tell the developer whether Claude is on in the support channel.